A job board uses Claude to clean up postings in bulk, and a developer is writing the check that decides whether the work has finished. The constant `MessageBatch.ProcessingStatus.ENDED` looks like an enum value, so the first draft compares it with `==`, as the team does for its own enums.

That habit doesn't carry over. In the Java SDK for the Message Batches API, which processes Messages API requests asynchronously, `processingStatus()` on a `MessageBatch` returns a class and not a Java enum. The comparison has to use `equals`:

```java
batch = client.messages().batches().retrieve(batch.id());
if (batch.processingStatus().equals(MessageBatch.ProcessingStatus.ENDED)) {
    System.out.println("Postings are ready to import");
}
```

The same form applies to a waiting loop, whose condition is `!batch.processingStatus().equals(MessageBatch.ProcessingStatus.ENDED)`.